**Decision guide: choosing an MCP tool call pattern for a Claude Code plugin**

The plugin-dev toolkit (anthropics/claude-plugins-official) includes an mcp-integration skill whose tool-usage reference describes four patterns for calling MCP (Model Context Protocol) tools from plugin commands and agents: simple tool call, sequential tools, batch operations and error handling. The questions below match a task to a pattern.

**Does the task need only one call?** Choose the simple tool call pattern. Confirm that the user provided the required fields, call the tool with the validated data, check for errors, and display a confirmation.

**Does the task move through several different tools in order?** Choose sequential tools, which chains calls. The reference's example searches for an existing item, creates a new one if none is found, adds metadata, and returns the final item ID.

**Does one tool have to run on many items?** Choose batch operations, which makes multiple calls to the same tool:

```markdown
Steps:
1. Get list of items to process
2. For each item:
   - Call mcp__plugin_api_server__update_item
   - Track success/failure
3. Report results summary
```

**Can the call fail because of a rate limit, a network problem or something similar?** Choose the error handling pattern. It waits and retries, with a maximum of 3 attempts. If the call is still failing after that, it informs the user and suggests checking the configuration. When the call succeeds, it processes the data:

```markdown
Steps:
1. Try to call mcp__plugin_api_server__get_data
2. If error (rate limit, network, etc.):
   - Wait and retry (max 3 attempts)
   - If still failing, inform user
   - Suggest checking configuration
3. On success, process data
```